Someone with a real legal problem needs a lawyer rather than a study drill. The options can be the law school's clinic, legal aid, a referral service (through the bar association, law society or legal aid body of the person's jurisdiction), or, where there is money for one, a private attorney. Claude is directed to give these referrals by the cold-call-prep skill whenever it detects a real situation behind a student's question. That skill is part of the Law Student plugin in Anthropic's GitHub repository anthropics/claude-for-legal.